# Self-check: true or false on Resumable Messages recovery

Each statement concerns a request that enables Resumable Messages, a beta on Claude Platform.

**1. An unfinished turn with no usable resumption token is lost.**
False. You can retry an earlier resuming request, start the turn again, or ask Claude to continue. Stops with `end_turn` or `tool_use` have steps of their own.

**2. Asking Claude to continue is the fix when the context window is full.**
False. Shorten the conversation, then start again.

**3. An earlier token can be replayed at any time.**
False. Resending an earlier resuming request with its token and blocks works only until that token expires. You discard the responses that followed it, and server tools can run again.

**4. Before adding a `user` message, some blocks must be deleted from the turn.**
True. A `server_tool_use` or `mcp_tool_use` block is removed when it has no result and isn't skipped. A `connector_text` block is removed when neither a tool call nor a `fallback` block follows it.

**5. On a message thread with no usable token, a new create request is always needed.**
False. Adding only a `user` message is the exception. Anything else requires the full conversation in a new create request, and so does a `thread_not_found` reply to that added message.

**6. Deltas with `replayed: true` can be thrown away.**
False. Leave such a delta off the display if the user has already seen that output, but include it when you build the block, which needs every delta.